A solo developer's podcast-research helper has grown a hand-written loop: call Claude, look for tool requests, run them, catch exceptions and reshape them into error replies, check argument types, then call again. Each new tool adds more plumbing, and she would rather spend the time on the tools themselves.

The tool runner in Anthropic's SDK targets that plumbing. It is an abstraction that automatically handles three things: the agentic loop (the repeated cycle of Claude requesting tools and receiving results), error wrapping, and type safety. Those match the parts she wrote herself. Without it, her code is responsible for parsing `tool_use` blocks, formatting `tool_result` responses and flagging failures with `is_error`. Moving the helper to the tool runner hands the loop, the error wrapping and the type safety to the SDK.